Hana is taking over administration of a research group's Claude project from a colleague who changed roles. She has two questions: what material has been added to it, and who has been given access.

The Claude Compliance API answers each with its own endpoint beneath the project's path. For the material:

```
GET /v1/compliance/apps/projects/{project_id}/attachments
```

This lists the files and documents attached to the project. For access:

```
GET /v1/compliance/apps/projects/{project_id}/collaborators
```

This lists the users, groups, and organization-wide grants on the project. The collaborators list thus covers more than named individuals, so Hana can see whether a whole group or the entire organization holds a grant. Both calls take the project's identifier in place of `{project_id}`.